**Decision guide: four Claude Code settings to review for 2.1.305 and 2.1.307**

Each question below points to one control described in Anthropic's Claude Code changelog.

**Do sandboxed commands on Linux need to create user namespaces?**
If they run something like Chromium or rootless podman, consider `sandbox.allowNestedUserNamespaces`, added in 2.1.305. Weigh the cost first: the changelog warns that it lets sandboxed commands get around the sandbox's file protections. If nothing you run needs user namespaces, there is no reason to accept that cost.

**Can a checkout hook on your self-hosted runner take more than 30 minutes?**
If so, raise `--checkout-hook-timeout-min` or set it to `0`. Starting with 2.1.307, a checkout hook is stopped after 30 minutes by default, and that stop fails the session's setup. Shorter hooks need no change.

**Were you relying on `allowedMcpServers` to hold back a managed MCP server?**
Look for stdio servers in `managed-mcp.json` whose only use of `${VAR}` is in `env`. Version 2.1.305 stopped filtering those through `allowedMcpServers`, so one that is absent from the allowlist loads after the upgrade. Use `deniedMcpServers` for any that must stay off.

**Does the VS Code extension need to trust an additional certificate file?**
Name the file with `NODE_EXTRA_CA_CERTS` in the environment or in user settings; since 2.1.307 the extension's own requests trust a file named in either place. That version also made the extension's requests and its voice dictation filter trusted certificates as the CLI, Claude Code's command-line tool, does.